Staff at a design agency keep copying material out of their Microsoft work tools and pasting it into Claude Desktop. Their administrator, Oluwaseun, wants Claude to reach those tools directly and is updating his network map before he switches anything on.

The remote Microsoft 365 connector is the piece he would configure, and it changes the map. In a Claude Desktop deployment managed with the Enterprise Admin Console, conversations go to the organization's inference provider and tool calls go to whichever connectors the administrator configures. This particular connector is hosted by Anthropic. Once Oluwaseun configures it, the connector's tool inputs and outputs, meaning what Claude sends to the tool and what the tool returns, pass through Anthropic's infrastructure. His map needs to show Anthropic on that path in addition to the inference provider.